**Q: My mother mentioned something called Lyft Silver. What is it, and why does it come up in connection with Claude?**

Lyft Silver is Lyft's service for older riders. It pairs a simplified app experience with dedicated, one-on-one human support, including high-touch onboarding from trained agents and a direct phone line. The link to Claude is about resources. According to Anthropic's case study, Lyft reinvested its savings from using Claude for customer support in programs like Lyft Silver. Before Claude, the resources for such a program would have been consumed by routine tickets, and this level of service wouldn't have been possible at the previous support volume.